A startup has disbanded its small internal tools team, and the team's shared inbox is about to close. Members of the company's Claude Team organization still see that inbox as the place to ask about seats, and the CEO, who is Primary Owner, is happy to take those questions herself for now.

The inbox is listed as the internal help contact, the person or team members contact about access, seats, and features the organization manages, available on Claude Team and Enterprise plans. To clear it, a Primary Owner or Owner goes to the Internal help contact section and clicks "Remove contact." Members then see the Primary Owner's name and email in Settings > Account again, so questions go to the CEO. If she later hires someone for the job, she can enter that person's address in Email and click "Save changes."